# Two Items in One Changelog Entry: Session Transcripts and a Workspace Header

Anthropic's changelog entry dated August 11, 2026 covers two items that concern different APIs, and it helps to keep them apart.

The first and larger item concerns the Compliance API. Anthropic announced that this API now hands back transcripts of sessions that people run on their own machines in Cowork and Claude Code. Enterprise organizations are the audience, and the release stage is beta. An organization authenticates with the Compliance Access Key it already holds. With that key it can work at three levels of detail: a list of sessions spanning the whole organization, the metadata for one chosen session, or that session's transcript.

The second item concerns the Claude API and takes a single sentence of the entry. Responses from the Claude API include a header with this name:

```
anthropic-workspace-id
```

That header identifies the workspace that the request resolved to.

The two items differ in how the information reaches its reader. Session data has to be asked for: a compliance team calls the Compliance API to list, fetch or pull. The workspace information comes along with a Claude API response, as a header. They differ in subject as well, since one describes Cowork and Claude Code sessions on users' machines and the other describes where an API request resolved. Anthropic states the beta and Enterprise conditions in the passage on transcripts, and it marks the note on the header as separate.